An insurer's claims team has a house vocabulary, and its reference summaries of policy documents use it consistently. The developer who generates summaries with Claude through the Claude API wants to know whether the output uses the same phrases, and has so far been searching each result by hand for a list of expected terms.

BLEU scores suit this check. BLEU was first developed for machine translation, but it can be adapted to summarization. It measures the precision of n-gram matches, where an n-gram is a run of consecutive words, between a generated summary and the reference summaries. The higher the score, the more the generated summary's phrases and terminology resemble those of the reference.

To apply it, the developer scores each generated summary against the team's references and includes BLEU in the prompt's empirical evaluation. ROUGE, which focuses primarily on recall, can cover the separate question of content coverage.